**Questions and answers: the incident threads in anthropics/oncall-kit**

*What is the On-Call Kit?*
It is Anthropic's kit behind the blog post at claude.com/blog/ai-ci-cd-on-call on building a CI on-call with Claude. It contains playbooks, templates and a guided setup that drafts those playbooks from a team's own incident history. Its README describes it as a reference implementation, not maintained and not accepting contributions.

*Is a thread such as INC-2016 a real incident report?*
No. The repository includes fictional incident threads as test fixtures, stored under `test-fixtures/corpus/threads/`. The file `INC-2016.md` says so in its title line:

```
# INC-2016 — 2026-05-30 (FICTIONAL — test fixture)
```

*What does that fixture contain?*
It is a brief, invented alert thread that follows one problem from start to finish. The `mq-stall` alert fires, and a responder named Priya Shah investigates with the `mq.depth` panel, the coordinator logs and the releases feed. She traces the root cause to a coordinator deploy that left a stale lease and froze the queue. Clearing the lease is the fix, and the closing message, stamped +27m, reads "metrics back to baseline. resolving."

*Does the kit depend on particular monitoring tools?*
It does not. A skill in this kit is a markdown instruction file that tells Claude how to do one job, such as triaging an alert or writing a handoff. No skill names a vendor. Skills refer to capabilities such as the metrics source, the log store, the pager and the code host, and a generated file, `STACK.md`, maps each capability to the tool that the channel has connected.

*How is the fixture licensed?*
`INC-2016.md` carries the header "Copyright 2026 Anthropic PBC" and the SPDX license identifier Apache-2.0, the same header as the kit's README.